A consultant supports two clients, a seed wholesaler and a printing company. Each wants Anthropic to drop its record of an Amazon S3 bucket that a Claude workspace once wrote to. She hopes to reuse one checklist for both.

That record is the bucket's storage destination in Enterprise Frontier Safeguards (EFS, in beta), and the platform decides whether it can be deleted. The wholesaler is on Claude Platform on AWS, where a storage destination can't be deleted once any workspace has used it. The printer is on Claude Platform, where deleting one for an Amazon S3 bucket is allowed only if Anthropic's records show that the organization uses Claude for internal tools alone. Her checklist should begin by asking which platform the client is on. A client who can't delete should talk to its Anthropic account team before removing Anthropic's access.